**Batch script, huge answer, print once at the end (Python)**

*Cron job. Ask Claude for something long, dump the text to stdout when done. Code?*

Open a stream with the Anthropic Python SDK and collect the result with `get_final_message()`. Streaming is used here because the SDK requires it for large `max_tokens` values, to avoid HTTP timeouts.

```python
client = anthropic.Anthropic()

with client.messages.stream(
    max_tokens=128000,
    messages=[{"role": "user", "content": "Write a detailed analysis..."}],
    model="claude-opus-5-6",
) as stream:
    message = stream.get_final_message()

for block in message.content:
    if block.type == "text":
        print(block.text)
```

Call `get_final_message()` inside the `with` block. It returns the complete `Message`, and the loop afterward prints only the content blocks whose type is `text`.